Anthropic's guide "The AI investment firm" names five controls on Claude's work. The first is that access follows existing permissions, and the second is that exact calculations run as code. Third, agents stay out of production paths. Fourth, a person signs off on the work. The fifth control is that everything is recorded. The guide presents them under the title "How the work is controlled."